A design director has linked her team's design tool and chat workspace to Claude and assumes that is enough for finding the official style guide. A colleague tells her those tools count differently from a shared drive.

The colleague is right about the Brand Voice plugin's discover-brand skill, which checks what is actually connected and sorts it into two classes. Document platforms are where brand guidelines, style guides, templates and decks live: Notion, Confluence, Google Drive, Box and Microsoft 365 (SharePoint/OneDrive). Supplementary platforms are Slack, Gong, Granola and Figma, which the skill regards as valuable for patterns but not as places where brand documents are stored. Her Figma and Slack connections both fall in the supplementary class, so she has no document platform connected yet.